**`.text` is empty since switching the advisor to Opus 5.6**

*Our code reads `.text` from every advisor result and worked fine with Opus 4.8. After changing the advisor to `claude-opus-5-6` we get nothing. How do I decrypt or extract the advice?*

You can't extract it. With the Claude API advisor tool (beta), Claude Opus 5.6 returns encrypted output, so the `content` of the `advisor_tool_result` block is an `advisor_redacted_result` and the payload sits under `encrypted_content`. An unconditional `.text` read finds nothing there. Opus 4.8 worked because it returns a plaintext `advisor_result`.

Encrypted advice can only be replayed. In a multi-turn conversation, append the full `response.content`, including the `advisor_tool_result` blocks, back to `messages` on the next turn. Change your code to check the `content` type first and read `text` only when it is `advisor_result`.